**Q: I'm a GC looking at Anthropic's Product Counsel Plugin. My understanding is that it drafts and a lawyer still makes the call. Is that right?**

Yes. The README of the Product Counsel Plugin in Anthropic's claude-for-legal repository says every output is a draft for attorney review, not a legal conclusion. The plugin reads the documents, applies your playbook, finds the issues and drafts the memo; a lawyer reviews, verifies and decides. The README describes three safeguards. Citations are tagged by source, so you know which came from a research tool and which need checking. Privilege markers are applied conservatively "so nothing waives by accident." Consequential actions, such as filing, sending and executing, are gated behind explicit confirmation.